**Q: So after I send a message in the Research Desk app, I get the agent's reply by streaming the session's events?**

Correct. Anthropic's Research Desk workshop for Claude Managed Agents (anthropics/cwc-workshops) states the lesson as "You read a session by streaming its events." A conversation is an event log, and reading the conversation means streaming that log.

You implement this in Act 1 as `TODO(workshop-2)`, located in `src/app/api/desk/stream/route.ts`. The route opens the session's event stream with this call:

```ts
client.beta.sessions.events.stream(...)
```

It then forwards each event to the browser as an SSE (server-sent events) frame. With this stub and the `user.message` stub filled in, you restart `npm run dev`, open the Desk tab, and the head-of-research agent's reply streams in.